**Q: What does a React component need to do before it can show a Zoom video session with the UI Toolkit?**

In the React example from the partner-built Zoom plugin for Claude, a `'use client'` component does its setup inside `useEffect`. It first POSTs `sessionName`, `userName` and `role` to the backend's `/api/zoom-token` endpoint and reads the JWT from the `signature` field. Next it dynamically imports the Zoom Video SDK UI Toolkit, taking the default export, and then the toolkit's CSS. The session renders into a `div` held by a ref named `containerRef`.

```typescript
const response = await fetch('/api/zoom-token', {
  method: 'POST',
  body: JSON.stringify({ sessionName, userName, role: 1 })
});
const { signature } = await response.json();

const uitoolkitModule = await import('@zoom/videosdk-zoom-ui-toolkit');
const uitoolkit = uitoolkitModule.default;

// @ts-ignore
await import('@zoom/videosdk-ui-toolkit/dist/videosdk-zoom-ui-toolkit.css');
```

The component returns the container:

```typescript
return <div ref={containerRef} style={{ width: '100%', height: '100vh' }} />;
```